Svetlana administers the shared service through which her company's Claude Code traffic reaches several model providers in a set order. She has two open tickets: one asks to route traffic through the company's AWS arrangement for Claude, and the other complains about requests to a provider that answers that it has no such model.

Both tickets match gateway changes in Claude Code 2.1.198 (July 1, 2026). The release added Claude Platform on AWS as an upstream provider, meaning a provider to which the gateway forwards requests, under the identifier `anthropicAws`. It also made model-not-found responses advance the failover chain, the sequence the gateway moves along when a request fails.

Svetlana can add `anthropicAws` as an upstream for the first ticket. For the second, a model-not-found answer moved the gateway onward in the chain as of that release.